**Why a footer link can be missing from a page read**

A link far below the visible area won't show up in a default tree read in Claude's browser use tool, because off-viewport elements are left out unless explicitly requested. The same holds for a read limited to interactive controls, which still covers only what is visible. Including the off-screen link requires the value `"all"`. These choices belong to the `filter` input of `read_page` in `browser_toolset_20260801`: omitted means all visible elements, `"interactive"` means visible interactive ones, and `"all"` extends past the viewport.